# Troubleshooting: iOS Simulator calls that are missing or failed in Claude Code telemetry

These entries concern `claude_code.host.mobile_simulator.action`, the OpenTelemetry event that Claude Code exports for actions handled by Claude Desktop's built-in iOS Simulator tools.

**No simulator events arrive.** Check the version first, since the event needs Claude Code v2.1.213 or later.

**Claude attempted a call, but no event matches it.** Some simulator tool calls send no event, and calls that Claude Code rejects are among them. For rejections by permission policy, query the tool decision events and filter on `decision: "reject"`.

**Every record says `"accept"`, even for a refused call.** This is expected. `sdk_host.decision` is a constant. It stays `"accept"` when the simulator tool itself turns the call down, for instance because the user didn't allow that device.

**A call failed and the cause is unclear.** Look at `sdk_host.success`, which is `"true"` or `"false"` according to the call's final result. When it is `"false"`, `sdk_host.error_type` is present. It holds a short category such as `"no_device"` or `"tool_error"`, or the name of the error's type. The error's message is not included. `sdk_host.duration_ms` shows how many milliseconds the call ran.

**`sdk_host.device_id` is absent.** Either Claude Desktop found no device for the call, or the action is one that omits the attribute, such as `build`. `sdk_host.device_specified` tells you whether the call named a target: `"true"` if it did, `"false"` otherwise. When an identifier is present, `sdk_host.device_id_kind` says what kind it is. A simulator's unique device identifier (UDID), for example, is written in uppercase and has the kind `"udid"`.